An engineering director at a retailer keeps some projects on GitHub and others on Azure DevOps. He wants a review that reasons like an intruder about his company's actual software, and he needs to know what such a review would read.

According to its Claude Marketplace listing, Rubrik Code Guardian uses Claude to review a secure copy of a customer's GitHub or Azure DevOps repositories. Both of the platforms he uses are named there. During the review, Claude traces how weaknesses connect, the way an attacker would. The listing adds that everything is grounded in the customer's own code, architecture and security context. The director's findings would therefore come from the retailer's repositories and the design of its own systems, with Claude working on the copy of the code.